**Q: Business Pulse arrows: what do they mean, and when does a number count as flat?**

The business-pulse output template in Anthropic's Small Business plugin uses three symbols: ▲ for up, ▼ for down and ▬ for flat. Flat means a change of less than 1%. An arrow never stands alone, since the template tells Claude always to show the delta value, meaning the size of the change, after it. Spacing is specified too. A space goes between the arrow and the value, so the correct form is `▲ USD 2k` and the incorrect form is `▲USD 2k`.